The lead of a small game studio wants his own wording to decide when an agent's work on a level editor counts as finished, and he wants to control the cycle himself.

A custom harness built from the anthropics/cwc-long-running-agents repository gives him both. It differs from Claude Code's built-in `/goal` command in three ways. The loop is run by the repo's primitives plus a loop he writes, where the built-in route has `/goal` run it. "Done" is judged by his own `agents/evaluator.md`, a subagent file carrying his prompt, instead of by the separate fast model that `/goal` uses to check a condition. The custom harness works in Claude Code, headless, or in the Agent SDK, while `/goal` works in interactive Claude Code, with `-p`, and in Remote Control.